# Decision Guide: Which Current Claude Model Should Replace Claude Fable 5.1?

All four models in the current lineup match Claude Fable 5.1 on two limits: a 1M-token context window and 128K tokens of max output on the synchronous Messages API. The choice turns on price, knowledge cutoff and default effort. Prices below are input / output per million tokens, against $10 / $50 for Claude Fable 5.1.

**If you want the closest specifications,** look at Claude Fable 5.2. It costs $8 / $40 and keeps always-on adaptive thinking (the model decides how much to think, steered by `effort`), the `high` default effort, and the June 2026 knowledge cutoff.

**If later knowledge matters,** consider Claude Opus 5.6 at $4 / $20 or Claude Sonnet 5.6 at $2 / $10. A reliable knowledge cutoff is the date through which a model's knowledge is most extensive and reliable. These two reach October 2026, whereas Claude Fable 5.1 has June 2026 for both its reliable knowledge cutoff and its training data cutoff. Both think adaptively at all times and default to `medium` effort.

**If base price dominates,** Claude Haiku 5.5 starts from $0.10 / $0.50. It offers adaptive thinking, `medium` default effort and a June 2026 cutoff.

**If most input comes from the prompt cache,** compare read prices, which vary by model as a share of base input price:

| Share | Models |
| :-- | :-- |
| 2.5% | Claude Fable 5.2, Mythos 5.2, Fable 5.1, Mythos 5.1 |
| 5% | Claude Opus 5.6, Opus 5.5, Sonnet 5.6, Sonnet 5.5 |
| 10% | Other models |

A cache read thus works out to $0.20 per million tokens on both Claude Fable 5.2 and Claude Opus 5.6.